A stage-lighting software vendor ships a cue-writing assistant on the Claude API and plans a second deployment on Claude Models on Google Cloud (Anthropic managed). Directors change house rules during rehearsal, and the assistant receives them partway through a conversation. The developer starts building a per-platform table of models.

One list covers both platforms. Mid-conversation system messages have identical availability on the two, in the Messages API (append a `role: "system"` message) and in Managed Agents (send a `system.message` event):

- Claude Fable 5.2, Claude Fable 5.1, Claude Fable 5
- Claude Mythos 5.2, Claude Mythos 5.1, Claude Mythos 5
- Claude Opus 5.6, Claude Opus 5.5, Claude Opus 5, Claude Opus 4.8
- Claude Sonnet 5.6, Claude Sonnet 5.5
- Claude Haiku 5.5

For a model outside these thirteen, the options are migrating to a supported one or using the top-level `system` field.